**Signing workflow in the `view-pdf` skill**

The `view-pdf` skill belongs to the PDF Viewer plugin in the GitHub repository anthropics/knowledge-work-plugins, and it gives Claude a four-step signing procedure:

1. Ask the user for the path of the signature or initials image.
2. Call `display_pdf`, the tool that opens a PDF in the interactive viewer, and check the returned `formFields` for signature-type fields, or ask which page and position to use.
3. Call `interact` with the `add_annotations` action, using `type: "image"` at the target coordinates.
4. Call `get_screenshot` to confirm the placement.

The result is a visual signature image rather than a certified or cryptographic digital signature.